Users watching the limits shown by `/usage` in Claude Code may wonder whether turning speech into text eats into them. It does not: the transcription itself is left out of those limits, and it spends neither tokens nor Claude messages. This holds for the speech-to-text step of voice dictation, the Claude Code feature for speaking prompts instead of typing them.